Finding which version of a memory is current in a Claude API memory store (beta) takes a comparison of IDs, because the versions themselves have no flag for the latest one. The memory object points to the version that holds its present content. A version whose `memver_...` ID equals the memory's `memory_version_id` field is the current one.